**What does the Computer Use Best Practices quickstart actually demonstrate?**

According to the README of Anthropic's `browser-use-demo` quickstart, the Computer Use Best Practices quickstart shows common patterns for making computer-use and browser-use agents more reliable and more cost-effective. Seven patterns are named:

- explicit tool definitions
- image sizing and pruning
- prompt caching
- server-side compaction
- batched tool calls
- a sandboxed shell
- trajectory recording

The Computer Use Best Practices quickstart runs a full GUI agent natively on macOS, using screenshot-and-click control plus a Playwright browser tool. The `browser-use-demo` README offers it as the place to look for production-readiness patterns, since the browser demo itself is kept deliberately minimal.